Two weeks into a rebrand, a product designer at a fitness startup needs the company's WeWeb app to carry the new look: reusable styles, a different default theme and a fresh set of icons. She checks whether she can handle the styling through Claude. The WeWeb plugin in the Claude marketplace, which connects Claude to WeWeb's no-code editor, lists tools for styling and design. For classes there are createClass and createDesignSystemClass. For design system tokens there is createDesignSystemTokens. The default theme has changeDefaultTheme. Icons have two tools, activateIconSet and checkIconNames. WeWeb's listing at claude.com/marketplace/plugins/weweb says WeWeb MCP gives access to all the features of the editor through Claude, and these six tools are among those it names for design work.